When a snapshot of a file from a Claude Design project becomes viewable beyond that project's sharing settings, because its content was published as a claude.ai artifact, the Claude Compliance API feed (`GET /v1/compliance/activities`) logs it. The entry names the project and can optionally state whether it is a "project", a "template", or a "design_system". Its object is `DesignProjectArtifactPublished`, shown here in part:

```json
{
  "type": "design_project_artifact_published",
  "design_project_id": "design_proj_01HX...",
  "project_type": "template"
}
```